**Sharing artifacts under a unique name**

To put their artifacts on a page of their own, a Max or Ultra subscriber can claim an @name that is unique to them and share their artifacts there. Anthropic described this option in its changelog entry of December 15, 2026, and marked it as beta. The page that holds the shared artifacts is the subscriber's Claude profile.